Reading ability in Python SDK code and JSON is all the coding the lessons themselves demand, because nothing has to be typed or run on the page. Hands-on practice is different: testing a technique against the Messages API calls for an API key from a Claude Console account, and computer use also needs a containerized desktop plus the learner's own driving code. These are the requirements of Claude Academy's "Tool use with the Messages API".